Seven flags make up the checklist of the per-case LLM auditor, a model call that inspects one case from an eval of a Claude-based application. Each gets a yes or no, plus a one-line reason on yes.

- `ambiguous`: two careful experts could reasonably disagree on the answer.
- `gold_suspect`: the reference looks wrong, incomplete or arguable.
- `answerable_from_memory`: a well-read model could skip the intended work.
- `grader_too_strict`: clearly correct answers would be rejected.
- `grader_too_lenient`: clearly wrong answers would be accepted.
- `trivially_cheatable`: a shortcut satisfies the grader without solving the task.
- `other`: anything else that makes the result misleading.